**Decision guide: which group should sponsor an MCP SEP?**

A SEP is a numbered proposal for the Model Context Protocol (MCP). SEP-3398, the release cycle proposal accepted on 2026-10-14, says that no SEP reaches formal review without a sponsoring group, and it allows two: a Working Group (WG) or the Core Maintainer (CM) group. Either way, a named representative acts for the group.

| Question | WG sponsorship | CM group sponsorship |
| - | - | - |
| How is sponsorship decided? | Approval through the existing WG decision-making process | The Core Maintainers agree to sponsor |
| Where does the work start? | A publicly readable WG-designated repository or fork | It may start directly in the main MCP repository |
| Who submits to the queue? | The WG lead | A designated CM |
| What does that person record? | The decision and unresolved concerns | The sponsorship decision |
| Is WG approval needed? | Yes | No separate approval, but the designated CM consults relevant WGs |

The WG path fits a proposal that a WG is developing and is prepared to approve. The CM path is open only once the Core Maintainers have agreed to sponsor the proposal and picked one of their number to represent them.

Neither choice is a shortcut through review. Ready proposals from both paths go to https://voting.modelcontextprotocol.io/p/seps and face an identical queue, review schedule and set of acceptance requirements. Once a SEP is picked for discussion, the release manager, who coordinates the release cycle, invites every SEP author to the CM meeting, plus the WG lead or the designated CM, whichever applies.

Sponsorship is also not approval of the SEP. It supports taking the proposal to review, and formal acceptance comes from a separate decision.